**Narrowing the error bars on a pass rate**

Error bars too wide to tell two versions of a Claude app apart can be narrowed in two ways: hold out more cases, or run every prompt more times. For a score where each run simply passes or fails, both moves feed the same quantity. The 95% confidence interval extends roughly `1/sqrt(n·reps)` to each side, where `n` counts test cases and `reps` counts repetitions per prompt. Under that approximation, doubling the cases and doubling the reps buy the same improvement, provided the reps re-sample the noise in question.